**Setting thinking depth on Claude Opus 5.6, Sonnet 5.6 and Opus 5.5**

*We ran Claude Opus 5 with default settings and are moving to Claude Opus 5.6. How do I control how hard it thinks, and is the default the same?*

Use `effort` inside the `output_config` object of the Messages API request. That is the depth control on Claude Opus 5.6, Claude Sonnet 5.6 and Claude Opus 5.5, where thinking is always on and thinking budgets are rejected.

The default differs. Those three models default to `medium`, while Claude Opus 5 defaults to `high`. A request that never set effort therefore goes from `high` to `medium` when you change models. To keep `high`, state it explicitly:

```json
{
  "model": "claude-opus-5-6",
  "max_tokens": 16000,
  "output_config": {"effort": "high"},
  "messages": [{"role": "user", "content": "Review this design"}]
}
```